**Still on claude-opus-4-8, and using Haiku too. Covered?**

*Before adding Resumable Messages, I need to know if our models qualify. We use claude-opus-4-8 and claude-haiku-5-5.*

Both qualify. Resumable Messages, the beta feature that continues a paused response with a resumption token, support these models:

- **Opus:** claude-opus-5-6, claude-opus-5-5, claude-opus-5, claude-opus-4-8
- **Haiku:** claude-haiku-5-5
- **Sonnet:** claude-sonnet-5-6, claude-sonnet-5-5, claude-sonnet-5
- **Fable:** claude-fable-5-2, claude-fable-5-1, claude-fable-5
- **Mythos:** claude-mythos-5-2, claude-mythos-5-1, claude-mythos-5

Among them, claude-opus-4-8 is the one version-4 model, and claude-haiku-5-5 is the one Haiku model. Requests opt in with the `resumption-2026-10-08` beta header and a `resumption` parameter of type `enabled`.